**So we have one API key for our chatbot and another for a nightly job, and I honestly can't tell which one eats the budget. Did Anthropic ever add a view that splits this up?**

It did, on June 27, 2024. That day the Developer Console, Anthropic's web console for the Claude API, gained Usage and Cost tabs showing API usage and billing broken down three ways: by dollar amount, by token count, and by API key. Since your chatbot and nightly job have separate keys, the API key breakdown is the one that separates them. Anthropic extended these pages on December 4, 2024, when it added the ability to group by API key on both Usage and Cost.